**We summarize long chats ourselves. Is dropping the thinking acceptable there?**

*Our app writes its own summary of older turns for Claude Sonnet 5.5 on the Claude API. Is using `"drop_block"` afterward a hack?*

That's a sanctioned use. `thinking.block_binding.prefix_mismatch_behavior: "drop_block"` (beta header `anthropic-beta: thinking-binding-controls-2026-08-01`) makes the API discard thinking blocks that fail the prefix check, meaning content before them changed. It fits two situations: a planned drop, such as the one following your own summary, and existing conversations that hold a change you're in the middle of fixing.

The misuse is leaving it on to mask a change your code goes on making. Dropping can cost more and affect output quality and latency. Once the invalid thinking blocks are no longer in the history, you can stop sending the setting.